Switching models partway through a Claude Code session in Claude Desktop is allowed, and so is switching the permission mode. Both are first chosen before the opening message, together with where Claude will run (the environment) and which project folder it works in. The environment, folder, and model controls sit in the row beneath the Code tab's prompt box; with those set and a permission mode selected, typing the task and pressing Enter begins the session.